**Q: I saw a "Tasks and Events" group listed in the Model Context Protocol community pages. What is it actually for?**

It is a Working Group (WG) of the Model Context Protocol (MCP) project, and its charter gives it two missions. The first is to continue developing Tasks, which is MCP's existing foundation for durable asynchronous execution. The second is to define how MCP servers proactively notify clients when state changes on the server side. If your question is about long-running work in MCP, or about how a server tells a client that something new is available without the client having to ask, the Tasks and Events Working Group is the group chartered to handle it.